**When I run the Zoom plugin's MCP setup command, what does Claude do once it has worked out whether MCP suits my project? And what if MCP only gets me partway?**

The `/setup-zoom-mcp` skill, part of the partner-built Zoom plugin in Anthropic's knowledge-work-plugins repository, gives Claude one conditional instruction for each case. If MCP is appropriate, Claude is to identify the likely Zoom MCP surface and the transport assumptions. If MCP alone is not enough, Claude is to define the REST API responsibilities separately, so the work assigned to REST is spelled out apart from the MCP portion. These are steps two and three of the workflow, following the first step, which classifies the goal as deterministic automation, AI tool orchestration, or a hybrid.